**`organization` and `workspace` spend limits in Claude Console**

The `organization` and `workspace` scopes of the Claude API's beta Set Spend Limit method (`POST /v1/organizations/spend_limits`) are the ones a Claude Console organization uses. Limits with these scopes are monthly and always carry an amount. Setting them through the API is in an early access preview, and the way to request access is to contact your Anthropic account team.

```json
{
  "amount": "50000",
  "scope": {"type": "organization"},
  "period": "monthly"
}
```